**Q: I heard Claude Sonnet 5.6 can invent values after old tool results get cleared. If I stay on Claude Sonnet 5.5, am I safe from that?**

No. Claude Sonnet 5.5 and Claude Sonnet 5.6 can both make up values from tool results that context editing has removed. The strategy involved is `clear_tool_uses_20250919`, which clears old tool results from the conversation.

What differs between the two models is the warning. Claude Sonnet 5.5 is warned before results are cleared, while Claude Sonnet 5.6 isn't and might fetch them again. Made-up values are possible on either one.

Whichever model you run, verify that your agent keeps the results it needs. For an inventory agent, that means checking that a stock count fetched early is still available when the final report uses it.